**Q: I've always read the W in MoSCoW as "rejected for good." Is that how the write-spec skill uses it?**

That isn't its definition. The `write-spec` skill in Anthropic's product-management plugin labels the category "Won't have (this time)": explicitly out of scope, but possibly revisited in future versions. MoSCoW is a framework for categorizing requirements, and the skill defines three other levels. Must have items are non-negotiable, since the feature is not viable without them. Should have items are important but not critical for launch, and they are treated as high-priority fast follows. Could have items are desirable if time permits, and cutting them will not delay delivery.